A useful latency optimization report for a Claude API application covers the handful of things that bear on the reader's decision and states what is untested. Two opposite failure modes spoil it. Hiding what wasn't tried is the first: the report stays silent about options that were never run. Padding is the second: the list fills up with items that don't matter to the choice. A good report is therefore short in what it selects and explicit about the gaps in its testing.